To keep a tool's schema out of Claude's context window until the moment Claude requests it, a developer on Claude Platform flags the definition as deferred and gives Claude a means of finding it. The flag placed on each such tool definition is:

```
defer_loading: true
```

The means of finding it is a tool search tool, which the developer adds as well. This on-demand discovery of deferred definitions is the approach called tool search.